**Q: Strange one. My MCP App renders perfectly for small queries on claude.ai, then fails to appear whenever the tool returns a lot of data. Why would size matter?**

There is a threshold at approximately 150,000 characters in claude.ai and Claude Desktop. Two conditions trigger the behavior together: the tool result is larger than that, and Claude's code execution sandbox is active. In that case Claude doesn't pass the result inline to the conversation. It saves the result to the sandbox filesystem.

What reaches your MCP App is a pointer to the saved file, not the structured content the app depends on. Without that content the app never hydrates, so nothing renders. Keep the initial tool result lean enough to stay below the threshold.